An async tool call in the Claude Messages API can receive more than one result. The first is a running result (`status: "running"`), and those that follow are late results. If a request lets any other content precede one of these late results, Claude never processes it, because the API rejects the request up front with status 400 and type `invalid_request_error`. A developer can recognize this case by the wording in the error message, which includes `` `tool_result` blocks must come before other content ``.